The month-end-prep skill in Anthropic's small-business plugin matches each processor settlement deposit against the ledger's bank deposit line. When amount and date agree within 2 days, the deposit is marked reconciled. A difference under 0.50 is treated as rounding or a fee, so it is noted but not flagged. A difference of 0.50 or more is flagged with the delta amount. These thresholds are in the business's own currency.